# Worked example: finding the minimum Claude Desktop release for a configuration

An administrator wants one managed configuration for Claude Desktop with five settings and needs the earliest release that contains all of them. The configuration will be delivered by a bootstrap server (remote JSON configuration) rather than by MDM (plist or registry deployment).

**Step 1: list each setting and the release that first shipped it.**

| Need | Key | First release |
| - | - | - |
| Drop `offline_access` from the OIDC scope request | `inferenceVertexWorkforceOidc.omitOfflineAccess` (boolean) | v1.17377.1 (2026-06-30) |
| Show admin-configured marketplace git URLs under the Directory's Organization tab | `allowedPluginMarketplaces` (`object[]`) | v1.17377.1 (2026-06-30) |
| Preselect the 1M-context variant in the picker when that model is the default entry | `inferenceModels[].prefer1m` (boolean) | v1.21459.0 (2026-07-14) |
| Supply a managed stdio MCP server's environment variables from an executable that prints them as JSON | `managedMcpServers[].envHelper` (string) | v1.21459.0 (2026-07-14) |
| Export traces | `otlpTracesEnabled` (boolean) | v1.22209.0 (2026-07-16) |

**Step 2: correct for the delivery channel.** `allowedPluginMarketplaces` was MDM-only in its first release. Per-user delivery through the bootstrap server came in v1.19367.0 (2026-07-07), where the key was marked beta, so that is the release that counts here.

**Step 3: take the latest release.** The answer is v1.22209.0, set by trace export, which was beta in that release.

**Step 4: check defaults.** `envHelper` results are cached, and the integer `envHelperTtlSec` limits their age to 300 seconds unless it is set.

Two of the settings in JSON form:

```json
{
  "otlp": { "tracesEnabled": true },
  "inference": { "credential": { "oidc": { "omitOfflineAccess": true } } }
}
```